An invoice-extraction service on Claude Opus 4.5 starts the model's reply with an opening brace to nudge it toward JSON, picks tool arguments apart with hand-written string matching, and sets `output_format` on some calls. It is migrating to Claude Fable 5.2 (`claude-fable-5-2`).

From Claude Opus 4.5 or earlier, three Messages API changes apply. The pre-written start of the reply is an assistant prefill, and system prompt instructions replace it. Tool input should be parsed with a standard JSON parser. Finally, `output_format` becomes `output_config.format`, which is spelled `output_config.format_` in the Ruby SDK, `outputConfig.format` in Java and PHP, and `OutputConfig.Format` in C# and Go.

One condition changes the last step. In an organization that uses customer-managed encryption keys, Claude Fable 5.2 doesn't support structured outputs. Such an organization sends neither `output_format` nor `output_config.format`, and validates the JSON in its own code.